**A 403 and a video thumbnail when publishing QuickDesign designs to Meta**

A 403 rejection of a design during a QuickDesign publish to Meta is what results when that design is not owned by the user who is logged in. Thumbnails are a separate matter: a video design needs one, but QuickDesign's backend finds it on its own from the design row. Both rules apply to the design ids passed to the QuickDesign CLI command `quickdesign meta publish`.